**Q: My understanding is that the comps-analysis skill only wants cell comments on numbers pulled from filings, and my own assumptions can go in unannotated. True?**

Not true. The output checklist of the comps-analysis skill in Anthropic's financial-services repository covers all hard-coded input cells, meaning cells that hold a typed value rather than a formula. Each one must have a comment giving either (1) the exact data source with citation or (2) a clear assumption with explanation. An assumed figure needs a comment just as a reported one does, and its comment explains the assumption. The checklist also requires hyperlinks where relevant, naming SEC EDGAR filings, Bloomberg pages and research reports as examples.